A developer whose sandbox request was rejected might wonder whether a different type of credential would get through. It may not. In Claude Managed Agents (beta), the calls that the Claude API rejects from `limited` networking cloud sandboxes can fail with more than API keys: the failures can extend to Claude API access tokens and to other Claude credentials. In particular, another organization's key must not be replaced with an access token from the organization that runs the session.